**What the first key in the list is guaranteed to be**

The ECDSA key that signs new checkpoints of an Access Transparency transparency log (beta) sits at the head of the key list, because ECDSA keys precede other algorithms and each algorithm's current signer leads its own group. Behind a signer come the rest of its algorithm's keys, newest first. A first element always exists, as the array is never empty. That array is `log_keys`, returned with `origin` and with `type` set to `transparency_log_keys` by the Compliance API's `GET /v1/compliance/transparency_log/keys`.